Users waiting on a long stretch of reasoning can be shown a number that grows as Claude thinks. The Claude API supplies the data for such a counter as approximate reasoning-token figures in the stream, a capability that is in beta. The figures appear in an extra `estimated_tokens` field on `thinking_delta` events, and sending the `thinking-token-count-2026-05-13` beta header is what adds that field. On models other than Claude Opus 5.6 and Claude Sonnet 5.6, no estimates come when `display` is `"summarized"`.